# Troubleshooting: Claude Code keeps rewriting its prompt cache

**Symptom.** Responses in Claude Code are slow and usage looks high, although the conversation grows only a little each turn.

**Background.** The prompt cache matches the beginning of each request (the prefix) exactly against recently processed content. A change anywhere in the prefix forces everything after it to be recomputed.

**Confirm the problem.** Have a statusline script read the `current_usage` object and display two fields that come back with every API response. `cache_read_input_tokens` counts what the cache served on the turn, charged at the model's cached token rate, which is lower than the standard input rate. `cache_creation_input_tokens` counts what the turn wrote to the cache, charged at the cache write rate. In a healthy session the read-to-creation ratio is high. When creation remains large on turn after turn, part of your prefix is changing.

**Find the cause.** Run `/usage` and look for `Prompt cache (main)` in the Session block. On Claude Code v2.1.260 or later, that line names the probable reason for the most recent miss, such as:

```
likely cause: tool definitions changed
```

This text appears only when Claude Code can identify a cause, so a miss may be listed without one.

**A misleading indicator.** In the VS Code extension, the prompt cache clock in the chat panel's prompt box may still be counting down while these misses happen. The clock only estimates the time left in the cache's five-minute or one-hour lifetime, and it restarts with each response that uses the cache. Actions that invalidate the cache, compaction aside, do not reset it, so remaining time on the clock does not rule out an invalidated cache.